**Q: I'm writing up my question and answer pairs for testing an MCP server. I remember the mcp-builder skill using XML rather than JSON for this. Is that correct, and what does it look like?**

Yes, XML is correct. The MCP Server Evaluation Guide in the mcp-builder skill of Anthropic's `anthropics/skills` repository gives this output format:

```xml
<evaluation>
   <qa_pair>
      <question>Your question here</question>
      <answer>Single verifiable answer</answer>
   </qa_pair>
</evaluation>
```

The root element is `<evaluation>`. Inside it, each question gets its own `<qa_pair>` element, which holds two children: `<question>` for the text the LLM must answer, and `<answer>` for the single verifiable answer you expect.